Four business students are finishing a group marketing project. One of them, Declan, used an AI tool for part of his section and hasn't mentioned it. He is now wondering whether he should tell his teammates and who answers for that section if something in it is wrong.

His questions fall under Diligence, one of the four Ds of the AI Fluency Framework taught in Claude Academy's AI Fluency for Students course. The other three competencies are Delegation, Description and Discernment. Diligence ensures that AI use is responsible, transparent and accountable. Declan can test his situation against those three words. Keeping quiet about the AI's part does not fit transparent use, and shrugging off errors in his section does not fit accountable use. Diligence works together with the other three Ds to create genuine AI Fluency.